**Which event tells me someone renamed a credential on a Claude Tag Bundle, as opposed to swapping its secret?**

A rename is `ccr_agent_proxy_credential_updated`. The Activity Feed records that event when a credential's name, hosts, or `auth` change. `ccr_agent_proxy_credential_rotated` is narrower: it's recorded when the credential's secret is replaced outside the Claude Tag API. Don't expect it for every secret replacement, because replacing a secret is one of the changes whose events differ between the API and claude.ai.

Two more events complete the set. `ccr_agent_proxy_credential_created` means a credential was added, and `ccr_agent_proxy_credential_deleted` means one was deleted. The Claude Tag API is in beta, for Claude Enterprise organizations only.